**Questions and answers: models in Claude Tag direct messages**

*Who can choose a model for Slack direct messages with Claude?*
Model choice belongs to Claude Tag, which Team and Enterprise plans include. It isn't offered on the individual Free, Pro, Max, or Ultra plans, or for third-party deployments. The organization determines which models a person can ask for.

*Where is the setting?*
Open the **Home** tab of the Claude app in Slack. If model selection is enabled for your organization, the tab has a model selector for one-to-one direct messages. New direct message conversations that you start with Claude use the model you pick.

*What does the selector list?*
It offers only the models that your organization allows. Each model family comes first as an option such as **Opus (latest)**, followed by the specific versions.

*What does a family option do?*
Every new direct message conversation starts on the newest model of that family.

*I changed the selector, and my open conversation didn't change. Why?*
The selector has no effect on a conversation already underway. Ask Claude to switch inside that conversation:

```text
@Claude switch to Claude Opus 5.5 for the rest of this thread.
```

*How far does that request reach?*
In a one-to-one direct message, it covers that conversation only. In a group DM, it covers the thread in which you make the request.